**Q: We have Zoom whiteboards from before. Which tools would Claude use to look them up, change their details or remove one?**

Zoom Whiteboard for Claude, the Claude marketplace plugin for Zoom whiteboards, has four tools for managing existing whiteboards:

```
list_whiteboards
get_a_whiteboard
update_a_whiteboard_metadata
delete_a_whiteboard
```

Looking boards up is covered by two of them: `list_whiteboards` lists whiteboards and `get_a_whiteboard` retrieves one. This matches the listing's statement that the plugin can "list or retrieve existing whiteboards on demand." Changing details falls to `update_a_whiteboard_metadata`, which updates a whiteboard's metadata, the information about the board. Removal is done with `delete_a_whiteboard`.